Jonas notices that his home-made MCP server keeps querying a shipping provider for clients that disconnected days ago. Each client connection started a background timer, and nothing ever stopped it. He is considering a nightly cleanup job.

Push delivery in the MCP Events Extension (SEP-3415, created 2026-10-05, status Final) ties that work to a request. In push mode a client opens `events/stream`, a long-lived request that carries events as notifications. The extension's non-normative SDK guidance scopes push state to the lifetime of that request. When it closes, all loops and listeners stop, including the internal polling loop that the SDK maintains for each push subscription.

With an SDK that follows this guidance, a closed stream ends the shipping queries made on its behalf. A client can end the stream deliberately by aborting the request stream on HTTP or by sending `notifications/cancelled` on stdio.